**I just got into Claude Duet and I'm new to all of this. Can someone walk me through linking my Shop Pay account?**

Connecting Shop Pay, Shopify's wallet, takes three steps inside Claude Duet:

1. Select your avatar in Claude Duet.
2. Select the option to connect payments, then choose Shop Pay. On mobile, you can instead select it from the recommended connectors list.
3. Sign in to your Shop Pay account and approve access.

Skip the connectors directory, since Shop Pay isn't listed there. Claude Duet is a research preview for Pro and Max plans in the US, and it's the only place where Shop Pay can be connected for now.